Kwame, a data analyst at a retailer, is loading AI course records into the company dashboard. His first attempt joined on email address and lost several people, and some completion dates looked a day off.

His input is the CSV download from Claude Academy Org reports. It has one row per learner per course, with these columns:

```
claude_account_id
learner_email
course_slug
course_title
state
enrolled_at
completed_at
badge_issued_at
```

The `state` value is Enrolled, In progress, Completed, Badge earned, or Withdrawn. Times are in UTC, so Kwame should convert them before showing local dates. Some rows have an empty `learner_email`, which is why his join dropped people; `claude_account_id` still identifies those learners and is the column to group by. Because a learner with three courses has three rows, a headcount needs distinct account IDs, not a row count.